**In our tutoring app a student works a problem for 6 to 45 minutes before every single message. We're on Claude Sonnet 5.5. Refresh pings or the hour-long cache?**

Use the 1-hour prompt cache duration. On Claude Sonnet 5.5 and Claude Opus 5.5, that's the better choice when every turn follows a pause of more than 5 minutes and few pauses exceed an hour.

Keep-alive requests, the pings that refresh the default 5-minute cache, add up when each turn needs them. In Anthropic's measurements on those two models, they cost a few percent more than the 1-hour duration with 6-minute pauses, and over 50% more with 45-minute pauses. Your whole range sits on the side where the 1-hour duration is cheaper.